Keeping API docs in sync with code can be handled inside the pull request itself. A path filter limits the workflow to PRs that touch the API files:

```yaml
on:
  pull_request:
    paths:
      - "src/api/**/*.ts"
```

A step then gives Claude a `prompt` asking it to update the API documentation in README.md to reflect the PR's endpoint changes. The presence of that prompt starts agent mode, which needs no @claude mention, and Claude's README edits are pushed back to the same PR. This pattern uses Claude Code Action (`anthropics/claude-code-action@v1`), whose documentation points to `examples/pr-review-filtered-paths.yml`.